When a file uploaded to the Claude Files API from PHP turns out to contain only its own filename, the likely cause is a path passed as an ordinary string. The Anthropic PHP SDK (0.43.0 or later, no beta header) uploads such a string verbatim as the file's contents. Reading from disk requires opening the file and wrapping the handle:

```php
use Anthropic\Core\FileParam;

$file = $client->files->upload(
    file: FileParam::fromResource(fopen('upload_me.txt', 'r'), contentType: 'text/plain'),
);
```

This string-as-contents rule applies to the `file:` argument of `$client->files->upload()`.